`MainWindow` is the top-level window in the Linux GTK example of the partner-built Zoom plugin (anthropics/knowledge-work-plugins). It derives from `Gtk::Window` and builds its widgets with `Gtk::make_managed`. Three `Gtk::ComboBoxText` selectors choose the camera, microphone and speaker, two buttons are labeled Join Session and Leave Session, and two `Gtk::DrawingArea` widgets with SDL embedded show self and remote video.

```cpp
m_cameraCombo = Gtk::make_managed<Gtk::ComboBoxText>();
m_micCombo = Gtk::make_managed<Gtk::ComboBoxText>();
m_speakerCombo = Gtk::make_managed<Gtk::ComboBoxText>();
m_joinButton = Gtk::make_managed<Gtk::Button>("Join Session");
m_leaveButton = Gtk::make_managed<Gtk::Button>("Leave Session");
m_selfVideoArea = Gtk::make_managed<Gtk::DrawingArea>();
m_remoteVideoArea = Gtk::make_managed<Gtk::DrawingArea>();
```